Revax's MCP, according to its Claude marketplace listing, gives cited answers across 30+ jurisdictions. The core coverage of this AI tax research assistant is UK tax. Revax also supports additional jurisdictions, and the listing names five of them as examples: Ireland, the US, Australia, Canada, and New Zealand.